**How to prepare a stakeholder summary: checks before drafting**

The stakeholder-summary skill, part of the commercial-legal plugin in Anthropic's claude-for-legal GitHub repository, condenses a finished contract review for a business reader. It tells Claude to work through these checks first.

1. **Look up the matter setting.** Read `## Matter workspaces` in the practice-level CLAUDE.md. When `Enabled` shows `✗`, which is the default for in-house users, work from practice-level context and skip to step 3. When it is enabled but no matter is active, ask: "Which matter is this for? Run `/commercial-legal:matter-workspace switch <slug>` or say `practice-level`."

2. **Load the matter.** With workspaces enabled, read the active matter's `matter.md` for matter-specific context and overrides. Outputs belong in `~/.claude/plugins/config/claude-for-legal/commercial-legal/matters/<matter-slug>/`. Files from any other matter stay unread unless `Cross-matter context` is `on`.

3. **Check where the summary is going.** If the user has named a destination, such as a channel, a distribution list, a counterparty or "everyone", ask whether it lies inside the privilege circle, the group within which the document stays protected. According to the skill, public channels, company-wide lists, the counterparty or opposing counsel, vendors, and clients (for work product) waive the protection.

4. **Identify the side.** The review memo was run against either the sales-side or the purchasing-side playbook, and the top of the memo should note which one. Match the voice to it. For purchasing, the summary tells the business owner "here's what we're getting and what we agreed to give up"; for sales, it says "here's what we're selling and what we're on the hook for." If the memo leaves the side unclear, ask the lawyer before summarizing.